**Q: Method and URL for unhooking a Claude Tag Bundle from Slack?**

Use the HTTP `DELETE` method on this path of the Claude API:

```
DELETE /v1/organizations/claude_tag/bundles/{bundle_id}/targets/{target_id}
```

This is the beta Detach Bundle endpoint for Claude Tag. The path carries two values. `{bundle_id}` is the Bundle's identifier and begins with `capp_`. `{target_id}` is the identifier of the Bundle Target and begins with `btgt_`; the Slack channel or workspace ID does not go there. With the host included, the URL starts with `https://api.anthropic.com/v1/organizations/claude_tag/bundles/`. The same route covers detaching from a Slack channel and detaching from a Slack workspace.